An HR generalist at a hospital group is rewriting the time-off rules and recalls that other policies point readers to them, though she cannot remember which ones. Step 3 of the handbook-updates skill, in Anthropic's employment-legal plugin, tells Claude to search the handbook for references to the changed section. It looks for three kinds. The first is other policies that cite this one, such as "see the PTO policy for accrual rates". The second is defined terms that the changed section uses or defines. The third is state supplements that modify it. For each cross-reference, the question is whether it still makes sense after the change, and Claude is told to flag any that break. The findings go into a cross-reference impact table that records whether each reference is still accurate and what fix is needed.